The team behind a freight-tracking dashboard merged a new file, `agents/customs-helper.md`, but the agent never appeared in their Claude workspace. Their pipeline syncs files to Claude API resources with the `ant` CLI, and its step reads `ant apply --yes`.

The missing piece is the directory argument. `ant apply` (CLI version 1.30.0 or later) records the resource each file created in a lockfile named `claude-lock.json`. A bare `ant apply --yes` reconciles only files the lockfile already tracks, so it skips a newly added one. The CI step should name the project directory:

```bash
ant apply --yes .
```

Here `.` is the project directory, and `--yes` applies without a confirmation prompt, which CI cannot answer. This step belongs on the default branch, after merge. With the directory named, the new agent file is picked up along with the tracked ones.